While reviewing a colleague's code for a fitness studio's live-class app, Hana notices that it assumes the video surface stays alive until the app itself removes it. She wonders whether Zoom might ever remove it first.

It can. The partner-built Zoom plugin in anthropics/knowledge-work-plugins warns that in Custom UI mode, where an app hosts meeting video in its own window, the Zoom Meeting SDK for Windows may destroy containers on its own, for example when a meeting ends. The app's pointer would then refer to something the SDK has already destroyed.

For this reason the `ICustomizedUIMgrEvent` interface has two callbacks. `onVideoContainerDestroyed` concerns the video container, which is the rendering surface, and `onShareRenderDestroyed` concerns the share render, the child window for screen shares. The app registers for these destroy notifications on the Custom UI manager:

```cpp
pMgr->SetEvent(&listener);
```

Hana asks her colleague to null out the matching pointer in each callback.